The Zoom plugin's Minutes Calculation for Billing guide, part of the anthropics/knowledge-work-plugins repository, gives two accurate-tracking practices that deal with people joining more than once. The first is to handle reconnections, because participants may disconnect and rejoin. The second is to deduplicate participants, because the same user may rejoin multiple times. Both apply to developers who calculate Zoom SDK usage minutes for billing and cost management.